Blended Phone + Contact Center Journey is the last of eight Zoom Phone scenarios in the partner-built Zoom plugin for Claude, published in Anthropic's `knowledge-work-plugins` repository. It routes phone interactions into Zoom Contact Center workflows for follow-up or for escalation. The routing uses shared context from a CRM, a customer relationship management system.